Prompts sent to the Claude API with an API key, and the responses that come back, can't be retrieved through Anthropic's Compliance API, and the same holds for Claude Console workloads. For these workloads, the Activity Feed shows administrative and resource events. Message content surfaces only as a flagged message returned by the Safety Cases API. The reason is scope: the chat, message, file, and session endpoints are limited to Claude Enterprise content.